**Team style guide: handling content blocks from Claude in Python**

These conventions apply to Messages API calls through the Python SDK that use thinking, Claude's reasoning step before an answer.

**Rule 1: Branch on block type.** Never treat the first block as the reply, since it isn't always the answer. The reference pattern is:

```python
client = anthropic.Anthropic()

prompt = "Why does this nightly export skip the last row of each file?"

response = client.messages.create(
    model="claude-opus-5-6",
    max_tokens=16000,
    thinking={"type": "adaptive"},
    messages=[{"role": "user", "content": prompt}],
)

for block in response.content:
    if block.type == "text":
        print(block.text)
```

**Rule 2: Name things accurately.** Don't call a variable `raw_reasoning`. The readable text of a thinking block is either a summary or empty, and it is never the raw thinking.

**Rule 3: Treat `signature` as meaningful data.** It holds the full thinking in encrypted form. It isn't written for people to read, and it exists so that Claude can pick up that reasoning in a later turn.

**Rule 4: Don't assume one round of thinking in tool loops.** When Claude Opus 5.6 (`claude-opus-5-6`) uses tools, it can think again after each tool result. This is called interleaved thinking.

**Rule 5: Explain in the pull request why a call benefits from thinking.** Claude writes one token (a word or part of one) at a time. Without thinking, it begins with the answer and has no chance to test an idea or spot a mistake first. Work with several steps, such as debugging, analysis and agent tasks, gains the most, so say which of these the call performs.